# Two layers of unions in a cited Claude API response (C#)

A union is a wrapper that holds one of several possible types. Code that reads a cited answer with the Anthropic C# SDK opens two such wrappers in turn, and each can be opened in two ways.

The outer layer is the content block. An entry of `response.Content` yields its underlying block through `.Value`, which lets `response.Content.Select(b => b.Value).OfType<TextBlock>()` (with `System.Linq`) keep the text blocks alone. Alternatively, `block.TryPickText(out var text)` reports whether one particular block is text and hands it over if so.

Between the layers sits a null check. A `TextBlock` lists its citations in `Citations`, and that property is null whenever the block cites nothing. Looping over `text.Citations ?? []` treats an uncited block as an empty list.

The inner layer is `TextCitation`, the union type of every entry in that list. One approach is `switch (citation.Value)`. The other is to call one of five accessors:

- `TryPickCitationCharLocation`
- `TryPickCitationPageLocation`
- `TryPickCitationContentBlockLocation`
- `TryPickCitationsSearchResultLocation`
- `TryPickCitationsWebSearchResultLocation`

Spelling differs within the list. The first three say `Citation`, and the two that concern search say `Citations`.

Consider an application that sends only custom content documents. Their citation type is `CitationContentBlockLocation`, which places its `CitedText` by block position, using `StartBlockIndex` and `EndBlockIndex`. The reader below passes through both layers:

```csharp
foreach (var block in response.Content)
{
    if (!block.TryPickText(out var text)) continue;
    Console.WriteLine(text.Text);

    foreach (var citation in text.Citations ?? [])
    {
        switch (citation.Value)
        {
            case CitationContentBlockLocation b:
                Console.WriteLine($"  blocks {b.StartBlockIndex}-{b.EndBlockIndex}: {b.CitedText}");
                break;
        }
    }
}
```